Two analysts can take identical usage data from a Claude eval run and arrive at costs that differ severalfold. One charges all input at the fresh-input price, and the other accounts for cached input being billed far lower; the higher the cache rate, the faster their totals separate. A different price sheet, or promo instead of standard rates, changes the result again. A cost-reduction search avoids this by locking and stating one set of these choices up front, known as its pricing basis.